# Worked Example: Reading a Memory Version Object from Amazon Bedrock

Redact a Memory Version, a beta endpoint of the Claude API on Amazon Bedrock, returns a `BetaManagedAgentsBedrockMemoryVersion` object. This type stands for one entry in a memory's history: a single change and the party who made it. Its example 200 response shows the shape:

```json
{
  "id": "memver_011CZkZBJq5dWxk9fVLNcPht",
  "content": null,
  "content_sha256": "ba7936d94c84d948a2232088f78228f175df6a8353b2d5bc9228eee5794a0024",
  "content_size_bytes": 28,
  "created_at": "2026-03-15T10:00:00Z",
  "created_by": {
    "session_id": "sesn_011CZkZAtmR3yMPDzynEDxu7",
    "session_thread_id": "sthr_011CZkZVWa6oJjw1rgXZpnBt",
    "tool_use_id": "sevt_011CZkZHLu7fYzm1hXNPeRjv",
    "type": "session_actor"
  },
  "memory_id": "mem_011CZkZ9X2dpNyB6YbtxvB6e",
  "memory_store_id": "memstore_01Wf3kQ8tZxB2mVr7HcJ4aNd",
  "operation": "created",
  "path": "/preferences/formatting.md",
  "redacted_at": null,
  "redacted_by": null,
  "type": "memory_version"
}
```

**What kind of object is it?** The top-level `type` is `"memory_version"`, and `id` holds the version's `memver_` identifier.

**Where does it belong?** Two fields place it: `memory_id` for the memory and `memory_store_id` for the store. Here `path` is `"/preferences/formatting.md"`.

**What happened?** The `operation` is `"created"`, and `created_at` gives the timestamp. The content-related fields are `content`, `content_sha256` and `content_size_bytes`, while `redacted_at` and `redacted_by` concern redaction.

**Who made the change?** The nested `created_by` object has a `type` of its own, `"session_actor"`. Three IDs identify the actor: `session_id` with the prefix `sesn_`, `session_thread_id` with `sthr_`, and `tool_use_id` with `sevt_`.

This object describes only one step in the memory's life. Each further change to `mem_011CZkZ9X2dpNyB6YbtxvB6e` would add another version, whether it arrived through the API or through a memory tool.